# Questions about starting an authorized MCP server in Python

These answers concern a server built on the Model Context Protocol (MCP) Python SDK that validates JWT access tokens issued by an OAuth authorization server.

**How is the server launched?**
Run `python server.py`. The file ends by selecting the Streamable HTTP transport and port 3000:

```python
if __name__ == "__main__":
    mcp.run(transport="streamable-http", port=3000)
```

**Why does it exit when the authorization server is down?**
The token verifier's constructor fetches the authorization server's metadata at startup, using HTTPX2:

```python
metadata = httpx2.get(METADATA_URL).raise_for_status().json()
if metadata["issuer"] != ISSUER:
    raise RuntimeError(f"Unexpected issuer: {metadata['issuer']}")
self.jwks_client = jwt.PyJWKClient(metadata["jwks_uri"], timeout=5)
```

The last line creates the PyJWT client that retrieves signing keys from the metadata's `jwks_uri`.

**What does "Unexpected issuer" mean?**
The `issuer` in the document at `METADATA_URL` differs from the configured `ISSUER` constant. Set `ISSUER` to the exact value from the metadata.

**Why are the settings built with `AuthSettings.model_validate({...})`?**
That call keeps the issuer string unchanged. Wrapping the value as `AnyHttpUrl(ISSUER)` would append a trailing slash, which matters because the issuer is compared character by character.

**Once the server is running, how do clients learn which scopes to request?**
They can't learn it from the challenge, because the Python SDK leaves `scope` out of its challenges. After a `401`, clients consult `scopes_supported` in the server's Protected Resource Metadata document.

**Will a client recover from a missing scope?**
It might not. After a `403`, some clients ask only for the scopes they already hold, so step-up authorization (a further request for more scope) might not get the one that is missing.